An engineer at an architecture firm sends many group removals in one batch and wants her log to show which person left which group, without tracking each request by hand. Her firm is a Claude Enterprise organization, which the RBAC Groups API requires.

The Claude API's Remove RBAC Group Member endpoint, `DELETE /v1/organizations/rbac_groups/{rbac_group_id}/members/{user_id}`, returns what she needs. Its response is a `DeletedRBACGroupMember` object with three fields. `type` names the deleted object type and is always `"rbac_group_member_deleted"`. `rbac_group_id` is a string, and so is `user_id`. She can write those two IDs from each response directly into the log line. Her batch should skip groups provisioned by an identity provider (source type `"scim"`), because the API cannot modify their membership.